**`org_claude_code_managed_settings_profile_updated`**

`org_claude_code_managed_settings_profile_updated` is an activity type in the Claude API's compliance activities feed, returned by `GET /v1/compliance/activities` as an `OrgClaudeCodeManagedSettingsProfileUpdated` object. It records that one of an organization's Claude Code managed-settings profiles was updated, meaning that the profile was renamed or its settings document was replaced. The record points to the profile's contents by identifier and version only. It does not contain the settings document.

```
GET /v1/compliance/activities?activity_types[]=org_claude_code_managed_settings_profile_updated
```